**"Data join" in root-cause-capa**

A data join, in the root-cause-capa skill of Anthropic's Claude for Manufacturing plugin, is a work order that a record ties to the lot, the part or the event, for example through a lot number on its row or a receipt against it. A work order that appears only in the free text of the nonconformance report (NCR) goes on the timeline labelled "per NCR text, not a data join", and each conclusion that rests on it says so. Claiming a join the data does not carry widens the suspect scope on an assertion, and that scope is the number a customer gets told.